A team receiving an escalation from support first sees a one-line summary, a severity rated Critical, High or Medium, the name of the target team, who reported it and when. Seven parts follow: Impact, an Issue Description of 3-5 sentences, What's Been Tried, Reproduction Steps, Customer Communication, What's Needed and Supporting Context. That layout is the brief template which Claude fills in under the customer-escalation skill of Anthropic's customer-support plugin.